**Payhawk is London-based and sells to larger companies, if I remember correctly. Is that so, and how widely does it operate?**

Your memory is accurate. Payhawk's listing in the Claude marketplace says the company is headquartered in London and has offices across Europe and the US. The customers it names are mid-market and enterprise companies, and it says it serves them in 33 countries. That figure is Payhawk's own claim in the listing. The company calls itself an AI-native spend management platform covering Cards, Expenses, Travel, Accounts Payable and Procurement, and it offers a plugin that brings spend management into Claude.